A freelance developer named Tomasz is writing a setup script for a language school's tutoring app. The script has to make a new container for memories, then print the containers so that he can see what is there.

The Claude Memory Stores beta API calls this container a memory store, and both of his steps use one path. The HTTP method decides which action happens:

```
POST /v1/memory_stores
GET /v1/memory_stores
```

Sending `POST /v1/memory_stores` creates a memory store. Sending `GET /v1/memory_stores` lists memory stores. Neither path contains an ID placeholder, because these two operations address the collection and not one particular store. Tomasz's script makes the POST call first and follows it with the GET call.